**Fallback entry fields: value, `null`, omitted**

A fallback entry tells the Claude SDKs' client-side refusal fallback middleware (beta) how a retry differs from the refused request. A field with a value replaces the request's value, a field set to `null` is removed, and a field left out keeps the request's value. `output_config` is handled per subfield under those same rules. On streaming calls in TypeScript, C#, Java and Ruby, only `model` and `speed` from the entry apply.

```json
{"model": "claude-sonnet-5-6", "speed": null}
```

This entry replaces `model` and removes `speed`.